**Spending an eval budget where the information is**

An eval for a Claude-powered app is often run many times, once for each round of prompt or model changes. When the projected cost is too high, three levers bring it down: grading with a cheaper judge model, caching more aggressively, and trimming the input set to the discriminating cases. The third lever changes what is measured, so it deserves the most care.

Consider a case that passes in every round, and another that fails in every round. Both consume tokens each time, and neither tells one round from the next. The cases worth keeping are found in the pilot, the first run of the eval. Rank its cases by three signals and keep the top K:

- the variance of a case's score across reps (repeated runs of the same case),
- its distance from the median,
- disagreement from the judge.

A trimmed eval has a fixed schedule. The K cases are run in every iteration round. The full set is run twice: on the baseline, and on the winning variant at the end to confirm the result.

The subset and the full set are different populations. Suppose the baseline scores 71% on the full set and a variant scores 58% on the K cases. Those figures cannot be compared, since the K cases were chosen by excluding the predictable ones. Compare subset scores with subset scores, and the baseline's full-set score with the winner's full-set score.

One more comparison belongs before the first paid call, as part of the minimum audit. Take the pilot's noise floor, the score movement that appears with no change to the app, and place it next to the size of the improvement the developer is hoping for.